**Q: Command is highlighted in Claude Code's `/` menu. Which key runs it?**

`Enter`. When Claude Code highlights a suggestion in the command menu, pressing `Enter` runs that suggestion, so you don't need to finish typing the exact name. For instance, typing `/adddir` highlights `/add-dir`, and `Enter` then runs it. The rules that produce this highlight require Claude Code v2.1.236 or later.

Check that a row is in fact highlighted. After a typo, the menu still lists close matches but highlights none of them, and `Enter` submits your text unchanged and reports "Unknown command". In that case, pick the right entry with `Tab` or the arrow keys.